A consultant who moves between client projects keeps his personal coding preferences in his home folder, with references to several other notes he wrote. A shared repository once asked him to approve outside files, and he wonders why his own references never trigger that question.

The difference is scope. In Claude Code, `~/.claude/CLAUDE.md` and `~/.claude/rules/` are user-scope memory files, which hold instructions he wrote himself. Claude Code loads their `@path` imports without the approval dialog and trusts them like the rest of his personal configuration. The dialog exists for project-level memory files whose imports resolve outside the working directory, since other people can commit those files to a shared project. One exception applies: the no-dialog treatment of user-scope imports does not extend to Cowork sessions on his desktop.